**Q: Which headers are mandatory when firing a Claude Code routine? Our HTTP wrapper sends `anthropic-version: 2023-06-01`, so do I need to bump it?**

No bump is needed. The experimental routine fire endpoint (`POST /v1/claude_code/routines/{routine_id}/fire`), which starts a run of a saved routine in Claude Code on the web, accepts every API version from `2023-06-01` onward, including `2026-10-21`, and behaves identically in each.

Two headers are always required: `Authorization`, set to `Bearer <token>` with the per-routine `sk-ant-oat01-` token, and `anthropic-version`. Add `Content-Type: application/json` only when the request carries a body. A missing or unsupported `anthropic-version` header produces a 400 `invalid_request_error`.